**Every Friday I type out the same formatting instructions for my status update. Can Claude save that routine?**

Yes, as a skill. Skills in Claude are saved instructions for work you do the same way every time, and they can capture a tone or a format that you want available on demand. Your Friday update fits that description. You'll find Skills among the options in the + menu. There is also a recording route: on most paid plans, you can record yourself doing a task once in the Claude desktop app and keep that recording as a skill.